# Decision guide: self-serve data channel or routine reporting channel?

Anthropic's "The Claude Tag guide for startups," written by Michael Segner and Jacqueline Wibowo and dated November 13, 2026, offers example Slack setups for both. Claude Tag is used by tagging @Claude in a channel and adding connectors to the team's tools.

**Choose self-serve data if people bring questions about numbers.** The example channels are #data-requests, #ask-revops and #metric-definitions, connected to dbt, GitHub, Metabase, BigQuery, Snowflake, Databricks and Notion. Each question gets its own thread, and the guide adds a weekly pre-standup readout, launch and experiment readouts, pipeline failure triage and new question triage. The starter instruction has Claude look at recent incidents, releases and Slack discussions before it explains a change, show its plan or SQL ahead of important runs, keep verified findings apart from assumptions, and close with open data quality warnings. When someone spots a mistake, Claude drafts a fix for a data team member to review.

**Choose reporting and handoffs if the deliverable recurs.** Reactive work starts with an event, while routine reporting belongs to Claude on a schedule, like a teammate's standing deliverable. With Routines, the outcome is described once and each result is posted where the team already works. The example channels are #sales-pipeline, #customer-handoffs, #standup-summary and #qbr-prep, with Notion, Google Drive, Gong, Salesforce and Gainsight. Suggested items are an end-of-day status draft, a brief before a quarterly business review and a deal handoff.

**If a data question repeats,** the self-serve instruction tells Claude to suggest scheduling anything that comes up twice.

**If the next step is unclear,** tag Claude and ask what it has learned about the org and which use cases it would expand to. The authors noted that the startups' wow moments were not always about speed: Claude often found something that nobody had asked it to look for, and some surprises came from its restraint or from unexpected exchanges.